Each Monday, an engineer at a solar-installation company posts a status summary to team chat. She'd like it to include every URL that Anthropic sends organization alerts to, and whether each is switched on.

These URLs are organization webhook endpoints, in beta on the Claude API, and the Python SDK lists them in one call. Here the client uses an Admin API key from `ANTHROPIC_API_KEY`:

```python
import anthropic

client = anthropic.Anthropic()

endpoints = client.beta.organization.webhooks.list()

for endpoint in endpoints:
    print(f"{endpoint.id}: {endpoint.url} ({endpoint.state})")
```

The SDK adds the `anthropic-beta: webhooks-2026-10-07` header itself. `endpoint.state` is `enabled` or `disabled`, which is worth reporting because Anthropic doesn't tell you when it disables an endpoint. An organization with no endpoints gets an empty list, `{"data": [], "has_more": false}`.